**Q: Studytote has skills for exams, flashcards and assignments already. So what's the study-coach one for?**

The study-coach skill in the Studytote plugin for Claude describes how to tutor a student with Studytote. Its scope is wide: it is meant for whenever a student asks for help with a course, homework, an assignment, an exam, flashcards or a study plan. There is one condition attached, which is that the Studytote tools are available. The other four skills, assignment-coach, exam-prep, flashcard-review and whats-due, each describe a particular job, while study-coach covers the tutoring approach across all of those kinds of request.